A dental-practice software developer sketches a tidy layout on Claude Platform: one organization, with a safeguarded workspace for internal engineering tools and a second workspace for the chart summarizer that handles protected health information (PHI).

The layout fails for Enterprise Frontier Safeguards (EFS), which is in beta. In the Verification Portal (portal.anthropic.com), a customer confirms which organizations don't process PHI, and creating or linking an organization there usually includes that confirmation. Anthropic keeps a record of it, the no-PHI record.

The record applies to the whole organization, so a separate workspace isn't enough to hold the chart summarizer. It also stops that organization from turning on HIPAA readiness, and only Anthropic support can remove it. The developer needs two organizations: one with the no-PHI record for the engineering tools under EFS, and one that doesn't get EFS for the summarizer.